**An input sanitizer that hates negative numbers**

An elevator-maintenance firm's debugging console lets engineers request the longest possible tool output in a transcript. The setting holds `-1`, yet every request fails. A JavaScript helper is the cause:

```javascript
const bytes = Math.max(0, setting); // turns -1 into 0
```

The Claude Compliance API's transcript endpoints, `GET /v1/compliance/apps/sessions/local/{session_id}/messages` for sessions on users' machines and `GET /v1/compliance/apps/sessions/remote/{session_id}/messages` for cloud sessions, have two truncation parameters: `tool_use_input_max_bytes` and `tool_result_max_bytes`. Each accepts a positive byte count or `-1`, which means the server maximum. A `0` returns a 400 `invalid_request_error`.

Exempt these parameters from the clamp so that the request goes out as intended:

```text
GET /v1/compliance/apps/sessions/remote/{session_id}/messages?tool_result_max_bytes=-1
```